Status 410 on a paged read of `/v1/organizations/analytics/usage` or `/v1/organizations/analytics/cost`, the beta Usage and Cost Analytics endpoints on Claude Platform, means that the paging cursor is no longer valid because the data was refreshed. curl users who pass `page=<next_page>` can receive it, and so can code that loops over an SDK iterator. The remedy is the same in both cases: begin again from the first page.